Two engineers at an energy company use Claude Code with Amazon Bedrock and renew their credentials differently. Wen's sign-in command updates the files in her `.aws` directory. Omar's internal tool leaves that directory alone and prints credentials as JSON.

Each needs a different Claude Code setting. Wen's flow writes to `.aws`, so she uses `awsAuthRefresh`, which runs only after a check of the current credentials against STS fails:

```json
{
  "awsAuthRefresh": "aws sso login --profile myprofile"
}
```

Omar's flow prints credentials instead, so he uses `awsCredentialExport`:

```json
{
  "awsCredentialExport": "/bin/generate_aws_grant.sh"
}
```

Claude Code always runs an `awsCredentialExport` command when it's set, without checking the ambient credentials first. It accepts the `aws sts` output shape and the flat `aws configure export-credentials` shape.